**RNA and protein compared: how each is prepared for totalVI**

A CITE-seq dataset has two halves: the transcriptome from scRNA-seq, and surface protein markers detected through antibody-derived tags (ADT). The totalVI reference in the scvi-tools skill of Anthropic's Bio-Research plugin prepares the halves differently before totalVI models them together.

| Aspect | RNA | Protein |
|---|---|---|
| `var['feature_types']` value in 10x Genomics Cell Ranger output | `'Gene Expression'` | `'Antibody Capture'` |
| Quality check | Mitochondrial genes flagged and QC metrics computed | Minimum and maximum counts per cell printed, along with mean counts of control proteins |
| Thresholds | `n_genes_by_counts` above 200, `pct_counts_mt` below 20, `min_cells=3` for genes | Isotype controls should have low counts |
| Feature selection | 4000 highly variable genes (HVGs) | All proteins are used |

For Cell Ranger output, both halves come from one call, `sc.read_10x_h5("filtered_feature_bc_matrix.h5", gex_only=False)`, with scanpy imported as `sc`, and are then split on the feature type.

On the RNA side, a gene counts as mitochondrial if its name starts with `MT-` (human) or with `mt-` or `Mt-` (mouse). The metrics come from `sc.pp.calculate_qc_metrics(adata, qc_vars=['mt'], inplace=True)`, and `sc.pp.filter_genes(adata, min_cells=3)` filters the genes. On the protein side, controls are found by looking for "isotype" or "control" in the protein name.

HVG selection touches RNA only. The reference calls `sc.pp.highly_variable_genes` with `n_top_genes=4000`, noting that CITE-seq uses more genes, together with `flavor="seurat_v3"`, `layer="counts"` and, when a batch column exists, `batch_key="batch"`. It then subsets the object to the selected genes, while totalVI uses every protein regardless of the HVG result.